A maintainer of a repository full of example notebooks keeps merging contributions that name outdated Claude models, and she wants a repeatable check to run on each pull request. The anthropics/claude-cookbooks repository on GitHub has one, defined as a Claude command in `.claude/commands/model-check.md`. The file's front matter states its purpose:

```
description: Validate Claude model usage against current public models
```

The body of the command asks Claude to "Review the specified changed files for Claude model usage." Claude compares each model reference in those files with the current list of public models, reports older or non-public names, and leaves its findings as a comment on the pull request. The maintainer can read that one file to see the whole procedure that the Claude Cookbooks check follows.